**Q: Do 500 and 529 from the Claude API need separate handlers, or can one branch cover both?**

One branch can cover the first response, which is the same for both: retry with exponential backoff, lengthening the wait after each failure. The Anthropic SDKs do this for 5xx errors automatically, with a default of `max_retries=2`.

The causes differ, so log them separately. A 500 (`api_error`) comes from a temporary Anthropic service issue or a bug in API processing. A 529 (`overloaded_error`) comes from high API demand or service capacity being reached.

Follow-up steps diverge as well. For persistent 500s, check status.anthropic.com. For 529s, consider a different model, spreading requests over time, or request queuing.